**The `iss` claim in SPIRE federation with the Claude API**

`iss` is the issuer claim of a JWT-SVID, the signed JWT that carries a workload's SPIFFE identity. With Workload Identity Federation in `discovery` mode, Anthropic matches `iss` against a registered federation issuer, then retrieves the JSON Web Key Set (JWKS) through that issuer's discovery document. SPIRE fills `iss` from SPIRE Server's `jwt_issuer` setting. The host that serves the discovery document and JWKS comes from the OIDC Discovery Provider's `domains` list. Both settings have to agree on one URL, and you register that URL with Anthropic.